`client.Beta.Environments.Archive` archives a Claude Managed Agents environment from the Anthropic Go SDK. An environment is the configuration that a session references through `EnvironmentID`. Once archived, it becomes read-only, and sessions that already exist on it continue. The method takes the context, the environment ID and an `anthropic.BetaEnvironmentArchiveParams` value, shown empty here.

```go
_, err = client.Beta.Environments.Archive(ctx, environment.ID, anthropic.BetaEnvironmentArchiveParams{})
if err != nil {
    panic(err)
}
```